**Troubleshooting List Plugin Versions (Claude Plugins API)**

This entry covers `GET /v1/organizations/plugins/{plugin_id}/versions`, available to Claude Enterprise organizations only, excluding those with HIPAA readiness enabled.

*The request returns 400 after `organization_id` was added.* This query parameter selects which organization to read, and it accepts two formats: the organization's UUID or its ID with the `org_` prefix. Anything else yields a 400.

*The request returns 404 with a parent-wide key.* A `read:org_audit` or `read:compliance_org_data` key created for all of a parent's linked organizations gets a 404 in two cases: the organization named is not a child of that parent, or the Plugins API is not available in that organization.

*The request returns 404 with any other key.* Such keys are confined to their own organization. Passing their own organization's ID is permitted, while passing someone else's gives a 404.

*The key has no organization of its own.* Add `organization_id`; for this kind of key it can never be omitted.

*The beta header was removed from the client.* Sending `anthropic-beta: ce-plugins-2026-09-01` is allowed but unnecessary. Once it is gone, check that `anthropic-version` is present, because a request without the beta header has to carry it.

*The rate limit is reached although this job makes few calls.* The ceiling of 300 requests per minute is counted neither per key nor per endpoint. It applies to the organization where the key was created (the parent, for a key without its own organization), and every Plugins API `GET` and validation request counts toward it. Look for other jobs using the API.